Signing in with Claude is prerelease software, classified as a Beta Service. It is provided under the developer's agreement with Anthropic, such as the Commercial Terms of Service, together with the Service Specific Terms. While the beta lasts, its endpoints, parameters and behavior can change, and the feature might not be suitable for production use.